**An unlabeled model comes before the labeled one**

To build a scANVI model that can transfer cell type labels from a reference atlas, the scvi-tools skill in Anthropic's knowledge-work-plugins repository (bio-research plugin) starts with a model that uses no labels. The call `scvi.model.SCVI.setup_anndata(adata_ref, layer="counts", batch_key="batch")` points it to the raw counts and the batch column of the atlas `adata_ref`. Construction and training follow:

```python
scvi_ref = scvi.model.SCVI(adata_ref, n_latent=30)
scvi_ref.train(max_epochs=200)
```

The settings are 30 for `n_latent` and 200 for `max_epochs`, and the unlabeled model trained in this first stage is scVI.